`detachVideo()` comes before `attachVideo()` whenever a participant's video quality changes in the Zoom Video SDK for Web. The video-rendering guide in the Zoom plugin for Claude lists this among its key points as "Detach before re-attaching". The app detaches the user's current video, attaches it again with the new `VideoQuality` value, and puts the returned element in the participant's container.

```javascript
await stream.detachVideo(participant.userId);
const element = await stream.attachVideo(participant.userId, quality);
```